Nadia is an on-call engineer at a travel booking company. She wants a dashboard that shows the jobs in one of her team's Claude environments, opens any single job in detail and lets her attach a note to it.

Those jobs are called work items in the Claude API beta reference, and three endpoints serve her dashboard:

```
GET  /v1/environments/{environment_id}/work
GET  /v1/environments/{environment_id}/work/{work_id}
POST /v1/environments/{environment_id}/work/{work_id}
```

List Work Items, the first, lists the work items in an environment. Get Work Item, the second, retrieves detailed information about a specific work item. Update Work Item, the third, updates work item metadata with merge semantics, so the metadata she sends is merged into what the item holds. The last two share a path and differ by method: `GET` reads the item and `POST` changes its metadata.